Enterprise Frontier Safeguards has beta status on Claude Platform on AWS, and a customer's use of it falls under that customer's agreement with Anthropic. Examples of the terms that form such an agreement:

* The Internal use only terms
* The Commercial Terms of Service, at https://www.anthropic.com/legal/commercial-terms
* The Service Specific Terms, at https://www.anthropic.com/legal/service-specific-terms